**The `security.yml` workflow for claude-code-security-review**

`.github/workflows/security.yml` is the workflow file that the Quick Start of the claude-code-security-review GitHub Action adds to a repository. It triggers on pull requests, runs its job on `ubuntu-latest`, and grants two permissions: `pull-requests: write`, which is needed for leaving PR comments, and `contents: read`.

```yaml
name: Security Review

permissions:
  pull-requests: write  # Needed for leaving PR comments
  contents: read

on:
  pull_request:

jobs:
  security:
    runs-on: ubuntu-latest
```